# Decision guide: image tools or more effort for Claude Sonnet 5.5?

An application that asks Claude Sonnet 5.5 about dense visuals has two levers. One is effort, the setting for how much the model thinks, which includes levels such as `high`, `xhigh` and `max`. The other is a set of image tools that let the model crop, zoom, or run code on the picture. With those tools, Claude Sonnet 5.5 reads dense charts and technical drawings markedly more accurately, but how the levers combine depends on the kind of image.

| Input | When image tools help Claude Sonnet 5.5 |
|---|---|
| Dense charts | At every effort level |
| Technical drawings | Only from `high` effort up, and most at `xhigh` and `max` |

**If the inputs are charts,** add tools before raising effort. Tools bring the larger improvement: in testing, Claude Sonnet 5.5 with tools at `high` effort read charts more accurately than it did at `max` effort without tools, and it did so at a fraction of the cost.

**If the inputs are technical drawings,** pair the tools with enough effort. Below `high`, the tools don't help on drawings, so a crop tool offered at `low` or `medium` won't close the gap. The largest gains from tools come at `xhigh` and `max`.

**If the inputs are mixed,** `high` is the lowest level at which the tools pay off for both kinds of image.

A working tool definition is available in the crop tool recipe at https://platform.claude.com/cookbook/multimodal-crop-tool.